**Which imports go at the top of a Python file once it's ported from the Claude Agent SDK to Claude Managed Agents? Is `claude_agent_sdk` still in there?**

The ported file drops that import. An Agent SDK program with a custom tool begins like this:

```python
from claude_agent_sdk import (
    ClaudeAgentOptions,
    ClaudeSDKClient,
    create_sdk_mcp_server,
    tool,
)
```

Its Claude Managed Agents (beta) counterpart imports the `Anthropic` client and instantiates it:

```python
from anthropic import Anthropic

client = Anthropic()
```

Everything after that hangs off three namespaces on `client`. You define the agent (model, system prompt, tools) through `client.beta.agents`, set up the environment that sessions use through `client.beta.environments`, and start sessions and exchange their events through `client.beta.sessions`. All three sit under `beta`.